A data scientist at a recycling plant has trained three versions of a bottle detector. None is good enough yet, and he has been changing settings by guesswork without knowing which run actually did best.

For this stage, the Ultralytics YOLO plugin for Claude offers the `yolo-tuning` skill. Its purpose is improving or comparing Ultralytics YOLO models in Ultralytics Platform or in code, or running hyperparameter search and autotraining. Hyperparameters are the training settings chosen before a run, and a search tries different values for them. To weigh his three runs against each other, the skill covers Platform experiment comparison. In place of guesswork, it includes a systematic improvement playbook. He gets the skill by adding the plugin to Claude from its marketplace listing.